**Q: If Anthropic's Slack data bot runs everything under one service account, can they tell who triggered an expensive query?**

Yes, after the fact. In Anthropic's deployment of Claude Tag as a Slack data analytics agent, every warehouse query carries labels that identify the surface, the conversation, and the requesting user, where Slack provides that last piece. Anthropic's data team notes in its August 13, 2026 article that these labels don't enforce anything at query time, so they will not block a query. What they give is cost attribution and audit trails: the team's own illustration is being able to determine afterward who asked the question that scanned 4 TB.